# Decision guide: user upload or organization plugin for a skill in Claude Desktop on 3P

An administrator of Claude Desktop on third-party (3P) with skill scanning on can let users upload a skill themselves or can ship it inside a plugin. Skill scanning is a model's check for signs of malicious content, and it treats the two routes differently.

## Does the skill depend on exact characters?

The scanning model doesn't see some characters that a program would act on. For that reason Claude Desktop strips or replaces them before the model reads the text, and it stores the text in that cleaned form. Look for these in the skill:

* a Windows batch file
* a signed or hashed file
* a reference to a file name that contains a curly quote

Any of them can break after a scan, and no exemption exists for an individual skill or plugin.

## Choosing the route

**The skill depends on such characters.** Deliver it in a plugin from your marketplace or your organization plugins directory. Claude Desktop leaves the files of these plugins unchanged. It also doesn't scan them, so inspect the skill's files yourself before release.

**The skill doesn't depend on them.** A user can upload it, and the scan runs when they save it.

## A consequence of the plugin route

The lack of scanning applies to plugins from any marketplace and to the skills they contain, not only to yours. You can stop users from adding their own marketplaces. Uploaded plugins are scanned from Claude Desktop 20.10192.0 onward and weren't scanned before that version.